**Recording tool-sent messages in Claude Code telemetry**

Text that Claude delivers by way of Cowork's message tool or SendUserMessage can show up in a team's OpenTelemetry data, provided response logging is switched on. Since Claude Code version 2.1.332, that text is reported in an event called `assistant_response`. An operator who expects the event and does not find it should check whether response logging is enabled, because the event is tied to it.